A school operations lead needs a recap of a bus-route review. She pictures three bullets for her manager, but she has only described the topic, and nothing in her request says what the finished piece should look like.

Anthropic's Claude Cowork Product Guide advises being specific about the output and lists four things to state:

- **Format:** markdown, docx, xlsx, or pdf.
- **Length:** one page, three bullets, or a full brief.
- **Audience:** your manager, an exec, or your team.
- **Tone.**

The guide treats a bare request such as "Write a summary" as much weaker than one that fixes these details. Applying the list, the operations lead would ask Claude Cowork for three bullets in a docx file, written for her manager in a plain, direct tone. For her own team, she might instead request a full brief in markdown.